After a long conversation is replaced by a summary, a record of finished actions has to be concrete: which items were created, modified or deleted, under which file paths, record IDs, URLs or names, and with which values, configurations or settings. The session memory prompt in the Claude Cookbook's Python recipe "Session memory compaction" has Claude collect successfully performed actions at this level of detail under the heading Completed Work.